# The life of one EFS project on Amazon Bedrock, from storage to shutdown

Enterprise Frontier Safeguards (EFS) places retained prompts and responses in storage that the customer controls. On Amazon Bedrock, a platform (a company serving Claude to its own end customers) isolates each EFS end customer in a dedicated Bedrock project linked to a user profile. After linking, the project passes through three stages.

**Activation.** The platform records the bucket and key with `aws bedrock put-project-data-retention-storage`, passing `--project-identifier "$PROJECT_ID"`, `--model-provider anthropic`, `--storage-destination customer_managed`, `--storage-configuration "kmsKeyArn=...,s3BucketArn=...,s3BucketOwner=..."` and `--region`. Each project gets this call, because storage is not saved on the account. Should AWS answer with `ConflictException`, Anthropic's approval is still on its way to AWS, and the platform tries again a few minutes later. Enrollment follows, using `aws bedrock put-trusted-access-program-project-enrollment` with `--opt-in enabled`.

**Operation.** While the project serves traffic, the platform follows the end customer's approval status. It also uses the newest eligibility list from Anthropic for each additional end customer that it onboards.

**Shutdown.** An end customer may leave EFS or lose approval, and the two exit steps have an order. First, the platform begins sending that customer's requests without a project. Second, it repeats the enrollment command with the opposite setting:

```bash
aws bedrock put-trusted-access-program-project-enrollment \
  --program-identifier anthropic-efs \
  --project-identifier "$PROJECT_ID" \
  --opt-in disabled \
  --region us-east-1
```

Once enrollment is disabled, a request that continues to name the project can fail with a 400 error, so rerouting first keeps live traffic away from that failure. Outside EFS, Amazon stores and reviews the end customer's retained requests.